**Design note: a client model for the Claude Tag Slack workspace response**

*Scope.* Our admin tool changes Claude Tag settings through the Claude API's beta endpoint `POST /v1/organizations/claude_tag/slack_workspaces/{id}`. This note records how we parse the 200 response and build requests. The field list comes from the endpoint's example response.

*Top level.* The record has `id`, `created_at`, `updated_at`, `type`, `slack`, `settings` and `sources`. We expect `type` to be `"slack_workspace"`. The `workspace_id` field is nested under `slack`, so it must not be read from the top level or merged with `id`.

*Settings.* The example shows `enabled`, `environment_id`, `guest_policy`, `instructions`, `model` and `reply_mode`. Two of these are objects and not bare strings: `guest_policy` appears as `{"type": "allow"}` and `reply_mode` as `{"type": "automatic"}`. Our parser keeps both as objects.

*Sources.* Each of the six settings has an entry of the same name in `sources`, shown in this form:

```json
{ "slack_channel_id": "slack_channel_id", "type": "slack_channel" }
```

One type cannot cover all six entries. `sources.instructions` is an array of these objects, whereas the entries for `enabled`, `environment_id`, `guest_policy`, `model` and `reply_mode` are single objects.

*Requests.* The request builder must tell an absent setting from a null one. An absent setting stays as it is, and a null setting is cleared so the workspace inherits it. Our serializer therefore emits only the keys that the user touched and never writes null as a default.